**What `"incomplete": true` means in a stream event**

`"incomplete": true` on a `content_block_stop` event marks a block that closed before it was finished, in a stream that uses Resumable Messages (a Claude Platform beta). The client omits that block from `content`.

```sse
event: content_block_stop
data: {"type": "content_block_stop", "index": 1, "incomplete": true}
```

The stream itself doesn't fill `incomplete_content`, the list that shows an unfinished block. The SDK's streaming helpers do that job by moving the block out of `content` and into `incomplete_content`.